A 400 error greeted the first deployment of refusal retries in a firefighter exam-prep service on Claude Opus 5.5. No model had produced any text.

The service uses server-side fallback, a beta on the Claude API and Claude Models on Google Cloud (Anthropic managed) that retries classifier-refused requests on another model. Errors on its `fallbacks` field form one documented troubleshooting category, beside requests that didn't fall back and responses from an unexpected model. These causes return a 400 error:

- A list outside the limit of one to three entries.
- An entry key other than `model`, `max_tokens`, `thinking`, `output_config`, or `speed`.
- `"default"` sent with `server-side-fallback-2026-06-01`; it needs `server-side-fallback-2026-07-01`.
- Any other `server-side-fallback` beta.
- An entry's `speed: "fast"` on a model with no fast mode.

The API validates the request against every named model before the first one runs, so it must be valid for each.